**Can I see what the Claude Code sandbox blocked on Linux?**

*Q: On my Linux machine, commands that Claude Code runs in the sandbox sometimes fail, and I can't tell what was stopped. One of them can't even write to a folder I allowed. Where should I look?*

A: Check the transcript view. Claude Code 2.1.359 (January 5, 2027) added the list of requests that the sandbox blocked to the transcript view on Linux. For your write failure, that release also added a warning for when sandboxed commands can't write to a folder you allowed because the folder is reached through a symlink (a symbolic link). If the path you allowed passes through one, that may be the cause. Confirm your installed version with:

```bash
claude --version
```